The clinical-trial-protocol skill from anthropics/healthcare handles a binary primary endpoint, such as the proportion of participants achieving treatment success at 6 months, by stating the expected proportion in the control group (P1), the expected proportion in the treatment group (P2) and the absolute difference (P2 - P1). The test is a chi-square test or Fisher's exact test. It typically assumes two-sided alpha 0.05 and power 0.80, and allocation is 1:1 unless another ratio is specified.